**Q: Our live Claude app gets plenty of prompt cache hits. Will the costs from my model and effort experiments reflect those savings?**

Not unless you warm each cell first. Claude's prompt cache is per-model, and on the Messages API the top-level effort shapes the rendered prompt, so you can't count on one model-and-effort cell reusing another's cache. Costs recorded during the walk are therefore cache-cold, and production will be cheaper than those readings by the cache rate. You have two options: warm the cache for every cell before measuring, or leave the cells cold and annotate the readings as cold so that nobody takes them for production costs.